A server upgrade is the fix when self-hosted Claude Managed Agents rejects a setting that its documentation shows. The condition matters: the setting has to be one that the self-hosted pages actually list. Confirm that your key matches the documented one exactly, since an unknown key in the YAML settings file keeps the server from starting, and then upgrade the server if it still refuses the setting.